While logging conversations for a tutoring app, Rafael wrote Python code that sorts each Claude reply into one of two bins: words for the student, or a request to run a function. Some replies seem to belong in both bins, and he suspects his logger is merging messages.

The logger is probably fine. In Claude tool use, a single assistant message can contain both a text block, which explains what Claude is doing, and a tool use block, which requests a tool call. The conversation history in the Claude Academy course on Claude with Google Cloud's Vertex AI shows this twice: one message pairs an explanation with the `add_duration_to_datetime` call, and a later one pairs text with the `set_reminder` call. Rafael should sort blocks rather than whole messages, much as the course's `run_tools` function picks out the `"tool_use"` blocks in a message.